**Everything in a customer's EFS bucket is encrypted and unreadable, right?**

I heard that with Enterprise Frontier Safeguards (EFS) on Claude Platform, the data in a customer-held bucket is sealed. So my customer's team sees nothing of the instructions my platform adds?

**Answer:** That's only partly true. Sealed Safety Data, the encrypted store of your prompts and instructions, is unreadable to them. But when a customer holds their own EFS bucket, their team can read two other things: the bucket's Transcripts and its Safety Cases. Transcripts are readable copies of prompts and responses. Transcripts and Safety Cases show a portion of your platform's prompt and instruction text, so expect some of that text to be visible to the customer.